**Q: We keep Allow local MCP servers off in our Claude Desktop on third-party (3P) settings, which also blocks Claude in Chrome. So we're covered for future updates, right?**

A: Only for versions before Claude Desktop 20.24353.0. Those versions don't connect to Claude in Chrome, Anthropic's browser extension, while **Allow local MCP servers** is off. In Claude Desktop 20.24353.0 or later, that switch doesn't affect Claude in Chrome at all.

If you've relied on it to keep the extension off, turn off **Enable for your team** before your devices update. That switch is on the **Claude in Chrome** page in **Organization settings** on claude.ai, while **Allow local MCP servers** is on the **Connectors** page under **Desktop 3P**.